`ToolParam` is a type in the Anthropic Python library that gives a tool schema better type checking. You import it from `anthropic.types` and wrap the schema dictionary in it. The wrapper is not strictly necessary for functionality, but it prevents type errors when the schema is used with Claude's API and makes the code more robust.

```python
from anthropic.types import ToolParam

get_current_datetime_schema = ToolParam({
    "name": "get_current_datetime",
    "description": "Returns the current date and time formatted according to the specified format",
    # ... rest of schema
})
```